A solar installer's backend posts hand-built request bodies to the Claude API and gets roof survey summaries back as JSON. It was written for Claude Opus 4.1 and puts its format setting in a top-level `output_format` field. The developer tests it against Claude Opus 5.6 and sees a 400 error.

That field is the deprecated parameter for structured outputs, the feature that shapes responses to a JSON schema. In the request body, it returns a 400 error unless the request adds the `structured-outputs-2025-11-13` beta header. The replacement is `output_config.format`, so move the value there. SDK spellings differ:

| Language | Name |
|---|---|
| Ruby | `output_config.format_` |
| Java, PHP | `outputConfig.format` |
| C#, Go | `OutputConfig.Format` |

Adding the beta header avoids the error for now, but `output_format` remains deprecated. The change applies to code moving from Claude Opus 4.5 or Claude Opus 4.1.